**Starting a dynamic workflow in Claude Code**

There are two ways to get a dynamic workflow in Claude Code from release 2.1.160 (June 2, 2026) onward: request one in your own words, or use the trigger keyword. Merely typing "workflow" is no longer a trigger, since that release renamed the keyword. The new one, which turns violet in the prompt input, is `ultracode`.